The monday CRM plugin for Claude is built on the official monday MCP connector. Its Claude marketplace listing states this directly in the sentence "Built on the official monday MCP connector." The plugin itself lets users run their monday CRM in plain language, with skills for tasks such as deal briefings, forecast dashboards and bulk data cleanup.